`config-test` is the `source.application` value on the synthetic prompt that **Test connection** sends in Inference hooks (Claude Enterprise only). Anthropic reuses that prompt for recovery checks, beginning 3 minutes after sustained failures trip the circuit breaker and repeating at most about once per minute. It is signed like other requests and holds no user content. Any valid verdict from your AI security server, allow or deny, resets the breaker and restores enforcement. A webhook failure keeps the breaker tripped and checking goes on. Servers built only for files must answer it too.